Sending a prompt to Claude Opus 5.6 from Go starts with a text block, which gets wrapped in a user message and placed in the request parameters beside the model and token limit. The Messages API call hands back two values, so the code checks the error before reading `Content`.

```go
client := anthropic.NewClient()
message, err := client.Messages.New(context.TODO(), anthropic.MessageNewParams{
	Model:     anthropic.ModelClaudeOpus5_6,
	MaxTokens: 1024,
	Messages: []anthropic.MessageParam{
		anthropic.NewUserMessage(anthropic.NewTextBlock("Hello, Claude")),
	},
})
if err != nil {
	log.Fatal(err)
}
fmt.Println(message.Content)
```

The `anthropic` package in this excerpt is the Anthropic Go SDK, fetched by `go get github.com/anthropics/anthropic-sdk-go/v2`.